`404` is the expected response from a self-hosted Claude Managed Agents server for two groups of requests, and each has its own fix. For APIs outside Managed Agents, the Messages API among them, use a second SDK client that calls the Claude API or your inference provider. For Dreams, a hosted Managed Agents feature that the self-hosted server doesn't have, remove the calls from your client.